Keeping an eye on a rival Etsy shop involves adding it to a saved set, checking the latest public figures for the shops in that set, and removing one when the seller wants to stop following it. For sellers who want to track, monitor or watch a competitor this way, the Claude plugin Competitor Shop Tracker for Etsy provides the skill named follow-competitor-shops.